Picture a conversation in a Claude app eval where an early assistant turn goes wrong and a later turn builds on that mistake yet reads well in isolation. A grader that looks at the later turn alone marks it good, even though the conversation as a whole has failed. Grading the conversation outcome is the default because of this weakness, which belongs to per-turn grading.